An education company wants an agent to tag 300 lesson files. The developer knows about a cap of 25 child threads and has started writing a batcher that feeds files in groups of 25 across separate sessions.

Dynamic workflows in Claude Managed Agents (beta, header `managed-agents-2026-04-01`) fit this job. A workflow run handles work with many pieces, such as hundreds of documents, and the server creates threads for it as needed. A thread is one agent's context-isolated event stream. Threads created for a run don't count toward the 25-child-thread limit, so that cap is no reason for the batcher.

The developer gives the agent dynamic workflows and adds a `system` prompt line saying when to start a run. A run still has a thread limit of its own, and going over it ends the run with `result.error.type` `thread_limit_error`.